**Four wrong assumptions about a quote tool in a Claude chatbot**

Anthropic's car insurance chatbot example (Python SDK, model `claude-opus-5-6`) gives Claude a client-side tool named `get_quote`. A client-side tool is one that Claude requests and the application executes.

*Assumption 1: defining the tool makes Claude compute the price.* The definition performs no calculation. It lets Claude signal that a tool should be used and with which arguments. Taking the action or fetching the data remains the application's job.

*Assumption 2: the description only needs to name the action.* The example covers the output as well as the action:

```python
"description": "Calculate the insurance quote based on user input. Returned value is per month premium."
```

*Assumption 3: the sample function produces real prices.* It is a stub that waits one second and gives every customer the same figure, 100 US dollars per month:

```python
def get_quote(make, model, year, mileage, driver_age):
    """Returns the premium per month in USD"""
    time.sleep(1)
    return 100
```

A working version can call an HTTP endpoint or query a database. The five parameter names are identical to the property names in the tool's `input_schema`, which is why the arguments in Claude's `tool_use.input` can be passed straight in with `get_quote(**func_params)`.

*Assumption 4: the tool's output belongs in an assistant message.* It travels back to Claude under the role `"user"`, and the `content` is a list that holds a `tool_result` block:

```python
{
    "role": "user",
    "content": [
        {
            "type": "tool_result",
            "tool_use_id": tool_use_id,
            "content": f"{result}",
        }
    ],
}
```

The application does not make up the value of `tool_use_id`. It copies the `id` field from the `tool_use` block in which Claude asked for the quote.